**Q: I exported `AWS_USE_FIPS_ENDPOINT=true` for the Claude apps gateway. That puts the Bedrock model calls on the FIPS endpoint, correct?**

It doesn't. `AWS_USE_FIPS_ENDPOINT=true` doesn't move model requests. To send them to the FIPS endpoint, set the Amazon Bedrock upstream's `base_url` field in `gateway.yaml` to `https://bedrock-runtime-fips.<region>.amazonaws.com`, filling in your region. For an upstream in AWS GovCloud (US), that looks like this:

```yaml
upstreams:
  - provider: bedrock
    region: us-gov-west-1
    base_url: https://bedrock-runtime-fips.us-gov-west-1.amazonaws.com
    auth: {}
```

The gateway reads its configuration once, at startup, so restart it after the edit. The environment variable has a different job: on an upstream with `assume_role`, it selects the FIPS endpoint for the gateway's STS calls.